**Getting the preserved-thinking probe to send an API key**

To have probe requests reach the Claude API's `/v1/messages` endpoint with an `x-api-key` header, export the key as `ANTHROPIC_API_KEY` and leave the token variable unset. The Python script `drop_block_probe.py`, which checks whether replayed `thinking` blocks survive on models with preserved thinking, never sends two credentials at once. A bearer token wins over a key, so a leftover `ANTHROPIC_AUTH_TOKEN` in the same shell means that only the token is transmitted.